Tracing a bug through several services, drafting a plan for a migration and explaining a file that a developer has never seen all call for reasoning over the repository. Finishing one line of code does not. Work of the first kind is what separates Claude Code from autocomplete. To show a skeptical teammate the difference, the Claude Code champion kit from Anthropic recommends running such a task live for two minutes.